The `anthropic-org-<ORGANIZATION_UUID>` label is a Google Cloud KMS key label that Anthropic requires for customer-managed encryption keys (CMEK) in Claude. It must be set to `true`. The placeholder stands for your Anthropic organization ID, which is the UUID without the `org_` prefix, written in lowercase. Anthropic's verification of the key fails if the label is absent.

```text
anthropic-org-<ORGANIZATION_UUID>=true
```